**Practice problems: searching Claude tiers and effort for a cheaper cell**

Setting: an eval-driven cost search on a grid whose rows are Claude model tiers (strongest on top) and whose columns are effort levels. A cell passes if it clears a pre-registered quality floor. Dollar figures are invented.

**Problem 1.** A tier's low-effort cell projects at $0.90 per task. The next tier down costs $0.50 at medium effort. Does the tier fail the price bar of the cost-plausibility screen?

*Solution.* It does not. The comparison is the right one (low cell against the next tier's medium cell), but a point estimate cannot show that the tier can't get under the bar. Measured projections have erred by about 2× on the optimistic side and 2.8× on the pessimistic side. Dividing $0.90 by 2.8 gives about $0.32, which is below $0.50.

**Problem 2.** Now no projection within the error band gets under the bar, but a report suggests the tier uses far fewer tokens on similar work. Is it moved to the above-grid extension?

*Solution.* It stays in the grid. Exclusion also needs an absence of measured or reported token-economy evidence that the tier closes the gap in this regime. Treat the report as directional, because such economies vary by regime and model pair, and those measured so far are single draws.

**Problem 3.** You start at the weakest tier at low effort and fail. What is the next cell?

*Solution.* It is undetermined. A higher tier and a higher effort are both uphill, and choosing means probing both. Entering at the top left avoids this, since pass and fail each prune in their own direction.

**Problem 4.** The entire top row fails. What do you report?

*Solution.* The eval sits at or above the models' capability frontier. Stop looking for savings and say that the upgrade concerns quality.